A developer adapting Anthropic's teacher skills for a tutoring company notices that the lesson data lists an answer box but gives no border, color or shape for it. He wonders whether something is missing. Nothing is. In the `k12-lesson-plan-creation` skill of the anthropics/k12-teacher-skills repository, the file `rendering/claude-artifact.md` treats `lesson.json` as the content of the lesson, and its blocks say what a thing is, not how it looks.

An answer box, for example, just means room to write. Claude is told to design each block in whatever way serves the page. That freedom covers appearance only. Everything in a `lesson.json` document has to go into its Claude Doc or onto its Design pages, the printable pages on the lesson's canvas, and any shared wording is used word for word.